# Troubleshooting: registering a tunnel certificate fails

**Applies to:** `POST /v1/organizations/tunnels/{tunnel_id}/certificates`, the Claude Admin API endpoint that registers a public CA certificate for an MCP tunnel. It is a beta endpoint, and it is deprecated in favor of `/v1/tunnels` on the Claude API.

**Start with the error body.** This endpoint can return the general HTTP errors that any method can return. It also has one specific code, `sandbox_egress_restricted`, which arrives with HTTP status 403. The code is the value of `error.details.error_code` in the response body, so inspect that field whenever you see a 403.

**Then compare the request with the endpoint's requirements.**

- *Beta header and scope.* Existing integrations continue to work during the migration window with `mcp-tunnels-2026-05-19` in the `anthropic-beta` header and the `org:manage_tunnels` scope. The value `mcp-tunnels-2026-06-22` and the scope `workspace:manage_tunnels` go with the newer `/v1/tunnels`.
- *Number of certificates in the PEM.* The `ca_certificate_pem` string has to hold exactly one X.509 certificate. Check whether the file you loaded is a bundle of several.
- *Private keys.* No private-key material is allowed in that string. Check for a file that combines a certificate and its key.
- *Length.* The string is capped at 8192 characters.
- *Certificates already on the tunnel.* Two non-archived certificates is the most that one tunnel can hold, so count what is registered before adding another.

**Consider the timing.** The endpoint will be removed once the migration window ends, and the promise that existing integrations keep working covers only that window.